A travel itinerary planner in Go is about to make its first Claude calls, and the founder asks three things: which model to start with, which is the strongest for a premium plan, and what to move to if the bill grows.

For code on the Claude API Go SDK, the recommended default is Claude Opus 5.6, with the id `"claude-opus-5-6"`, so the planner starts there unless there is a reason to choose otherwise. The most powerful model is Fable, `"claude-fable-5-2"`, which answers the premium-plan question. When a cheaper tier is wanted, the choice should stay in the current generation: `"claude-sonnet-5-6"` or `"claude-haiku-5-5"`.

Each id goes into the request's `Model` field as a plain string, as in `Model: "claude-opus-5-6"`, so changing tiers means changing that one value.